"Use the cheapest Sonnet," writes the manager of a veterinary appointment-reminder service. The developer assumes that an older release must be the bargain and starts typing the ID for Claude Sonnet 4.6.

That assumption does not match how the phrase resolves on Claude Platform. "Cheapest sonnet" means Claude Sonnet 5.6, model ID `claude-sonnet-5-6`. It belongs with "newest sonnet", "latest sonnet" and any other wording that picks a Sonnet by attribute instead of by version number, and all of these lead to the same ID. Plain "sonnet" does too.

An earlier Sonnet is selected by naming its version, as "sonnet 4.6" selects `claude-sonnet-4-6`. The manager named no version, so the reminder service gets `claude-sonnet-5-6`. Had the message said only "cheap", without the Sonnet family, the match would have been Claude Haiku 5.5, `claude-haiku-5-5`.